# Loopback access in Anthropic Sandbox Runtime on Windows

Anthropic Sandbox Runtime (`srt`) is a beta research preview that enforces filesystem and network restrictions on processes at the operating-system level, without a container. Its Windows support is in alpha.

Out of the box, a sandboxed command on Windows can reach only one kind of thing on `localhost`: the sandbox's own proxies. A development server is out of reach, a database is out of reach, and so is a server that a different sandboxed command launched.

The setting that lifts this restriction is `network.allowLocalBinding`, which is also the setting that opens local ports on macOS. It is off by default. On Windows it is a property of the install, so an install flag goes together with the configuration key:

```powershell
npx @anthropic-ai/sandbox-runtime windows-install --allow-loopback
```

```json
{ "network": { "allowLocalBinding": true } }
```

The opening is broad. Loopback here means the addresses `127.0.0.0/8` and `::1`, over both TCP and UDP, and any service listening there becomes reachable no matter who started it or when. That includes a local proxy or forwarder that carries traffic off the machine. The domain allowlist, which controls the hosts that sandboxed commands may contact, does not cover such a forwarder.

Two things remain closed. Connections to any address outside loopback stay blocked, and the machine's own LAN address counts as such an address. A single loopback port, `1`, also stays blocked, because the sandbox uses it to check its own fence.

This behaviour belongs to the default `srt-win` backend. The experimental MXC backend refuses `network.allowLocalBinding: true` with the code `backend_unsupported`.